**Getting shorter or more structured replies from Claude in a Slack channel**

A team that finds Claude's replies too long has to say so, because Claude won't infer the preference:

```text
@Claude remember for this channel: keep replies to three sentences unless someone asks for detail.
```

A team wanting firmer structure makes the same kind of request:

```text
@Claude remember for this channel: always format reports as a table, and ask before posting anything longer than a screen.
```

Afterward, a question about what Claude remembers of the channel reveals which instructions were kept. This is explicit steering in Claude Tag: describe the behavior, then ask Claude to remember it.